**Sending a test span from the shell with an Anthropic API key**

With an API key in `ANTHROPIC_API_KEY` and a telemetry destination's ID in `DESTINATION_ID`, one curl command makes the Claude API deliver a test span to that destination. No request body is needed, so the command declares a content length of zero:

```bash
curl https://api.anthropic.com/v1/organizations/telemetry_destinations/$DESTINATION_ID/test \
    -X POST \
    -H 'Content-Length: 0' \
    -H 'anthropic-version: 2026-10-21' \
    -H "Authorization: Bearer $ANTHROPIC_API_KEY"
```

This request invokes the Test a Telemetry Destination endpoint.